At an online retailer, one team manages encryption keys and another manages storage buckets for Claude on Google Cloud's Agent Platform. Aiko, on the storage team, has been copying the key team's current settings into each of her requests so she won't wipe them out.

She can stop copying. The body of the Claude API beta endpoint Update Google-Managed Project Data Controls, `POST /v1/organizations/providers/google/projects/{project_number}/data_controls`, has two optional parameters: `cmek`, the customer-managed encryption key control, and `storage`, the customer-owned storage control. A caller sends `cmek`, `storage`, or both, and leaving one out keeps that control as it is.

Aiko's body therefore needs only `storage`:

```json
{
  "storage": {
    "type": "enabled",
    "buckets": {
      "us": {"project_number": "123456789012", "bucket_name": "retail-claude-us"}
    }
  }
}
```

The key team likewise sends only `cmek`. When the two teams make a joint change, both parameters go in one request.